A code-generation plugin ran smoothly until its author changed a file-writing tool so that code appeared sooner. Now the Python process occasionally crashes on the line that turns Claude's tool arguments into a dictionary.

The change was fine-grained tool streaming on the Claude API, enabled with `eager_input_streaming` set to `true`. In that mode the API neither buffers nor validates the tool's input before sending it, so the string built from the `partial_json` fragments is not guaranteed to be valid JSON. The parse must be guarded. In Python, with `raw_input` holding the accumulated string at `content_block_stop`, that means catching `json.JSONDecodeError`:

```python
try:
    parsed = json.loads(raw_input)
except json.JSONDecodeError:
    print(f"Invalid tool input: {raw_input}")
else:
    print(f"Tool input: {parsed}")
```

When the exception fires, the tool cannot be run, and the plugin reports the failure to Claude in a tool result with `is_error` set to `true`.